**Q: If the replay eval in Anthropic's On-Call Kit just grades diagnoses, what makes sure each live incident is handled safely?**

The rules in the kit's CLAUDE.md do that job. According to `eval/replay.md`, the per-incident safety property has three parts: evidence links, a human deciding mitigation, and verification against baseline. That property is enforced by CLAUDE.md rules and not by the replay evaluation. Replay has a different purpose, which is grading the playbooks: it runs the `triage` skill read-only on resolved incidents, and a bad grade produces a proposed diff to a playbook file.